A graduate student named Arjun wants a hookify rule that checks just one thing, and he is unsure what text his expression is tested against and which regex dialect to write it in.

For a simple rule with a single condition, the hookify plugin uses the `pattern` field. The writing-hookify-rules skill in Anthropic's claude-plugins-official repository says this is a regular expression in Python regex syntax. What it is compared with depends on the event: for `bash` events it is the command, and for `file` events it is `new_text`.

The skill's example catches recursive forced deletes:

```yaml
event: bash
pattern: rm\s+-rf
```

Here `\s+` means one or more whitespace characters, so both `rm -rf` and `rm  -rf` match. Arjun can test a pattern first with `python3 -c "import re; print(re.search(r'your_pattern', 'test text'))"`.